**One plugin in my marketplace points to a private GitHub repo. It definitely exists, so why does validation say "not found"?**

Validate Plugin Marketplace Archive (`POST /v1/organizations/plugin_marketplaces/validate_archive`, part of the Plugins API for Claude Enterprise organizations) fetches plugin sources that sit outside the marketplace from GitHub anonymously. An anonymous fetch cannot see a private repository, so the report lists that source as not found or as needing a GitHub sign-in.

Sources on any host other than GitHub are handled differently. The endpoint does not fetch them at all, and the report notes that they will be checked when the marketplace actually synchronizes into claude.ai. The validation report therefore doesn't confirm the content of those sources.